**Session with a budget stopped accepting my messages**

*I put a budget on a Claude Managed Agents session that uses async tools (beta). It ran fine for a good while, and now sending `user.message` gives me a 400. Could the budget be behind it?*

It could. Once a session has reached its budget, the API rejects `user.message` events with status 400. The fix is to raise the budget or remove it.

If you raise it, mind the unit: a Managed Agents budget amount is in cents, so `"500"` is $5. Status 400 has other causes for `user.message` too, such as a workspace that doesn't allow the session's inference geography, so look there if the session hasn't reached its budget.